An online shop evaluates product descriptions written through the Claude API by having a second model score each one, a setup called an LLM judge. The script adds generation and scoring spend into a single cost column, and the two prompts under comparison look almost equally expensive. The developer suspects the gap is really larger.

Mixing the two can hide or dampen the cost difference between variants, since the scoring spend sits on top of the number being compared. The judge's cost belongs in its own record. On each result row, the shop can store fields such as `judge_model` for the model that did the scoring and `judge_usage` for the tokens it consumed. The cost column for each variant then holds only the description-writing spend, derived from that row's recorded tokens and actual model.